**Q: If the law-student plugin's exam-forecast skill shows that a topic rarely appears on my professor's exams, I can cut it, right? And will it notice the new case she keeps raising in lecture?**

No on both counts. The skill, in Anthropic's claude-for-legal repository, states that a forecast is "weighting, not elimination" and does not replace studying everything on the syllabus. It warns that skipping a topic because it is historically under-represented "is how students get burned." As for the lectures, the skill cannot see that a professor has shifted focus this year, such as by emphasizing a new case in class, unless you tell it. Mention that case when you run the forecast.